Multi-Location Weather and Multi-Location Air Quality are the two comparison widgets with "Multi-Location" in their names in the Tomorrow.io Weather MCP App, a Claude marketplace plugin. The first sets current conditions side by side for up to 6 cities. The second compares AQI, the Air Quality Index, across up to 6 locations. Each renders as an interactive widget within a Claude conversation.